An event planning agent has worked through dozens of vendor quotes, and its developer wants to swap the old turns for a short recap of the decisions so far.

The agent runs on a message thread, the Claude API beta feature (header `message-threads-2026-08-12`) that stores a conversation on the server. Threads are append-only, so earlier turns can't be replaced in place. Compacting means starting a new thread from the summary.

One approach is to write the recap in your own code and send it as an ordinary message in a new request with `"thread": {"type": "create"}`. Include `system` and `tools` again, since the new thread takes them from its own create request. Later turns continue from the new response `id`.

No beta header beyond the thread header is needed for this, and it works on every model and platform that supports threads.